**Telling a finished Claude Managed Agents session from a failed one**

When an agent completes its task normally, the session reports `idle`, the same value it shows while waiting for input or for a tool confirmation. A client watching for `terminated` as a sign of completion would miss it, since that value appears only after an unrecoverable error or after the session is archived. Between those, `running` indicates active work and `rescheduling` indicates a transient retry. These four values are the session statuses of Claude Managed Agents, Anthropic's hosted agent harness.